**`[Screen Reader Mode: on via flag]`**

`[Screen Reader Mode: on via flag]` is the announcement that Claude Code v2.1.206 and later prints as the first line of a session when screen reader mode is on. The ending can instead be `via env` or `via settings`. Screen reader mode itself, the CLI's plain sequential text interface, is available from version 2.1.181 and announces itself on the session's first line.

```
[Screen Reader Mode: on via flag]
```